**When a read restriction withholds a memory file in Claude Code**

A read restriction can keep Claude Code from loading a memory file even though the file exists. The session then proceeds without the instructions that the file holds, which needs no fix if you wanted the restriction. Interactive sessions tell you about it in the conversation view, giving the reason in parentheses and, from v2.1.292, the file on a separate `path:` line. That notice has the form `Instruction file not loaded (<reason>):`, with reasons such as `a Read deny rule covers it`.